After upgrading his company's assistant client, Oluwaseun finds that it rejects replies from an older inventory server, while newer servers work. The failing replies lack the field that says what kind of result they are.

That field is `resultType` in the Model Context Protocol (MCP). It appears on results such as `ReadResourceResult` (for `resources/read`) and `ListResourceTemplatesResult` (for `resources/templates/list`), and it lets the client determine how to parse the result object. Servers implementing protocol version 2026-07-28 MUST include it.

Earlier protocol versions have no `resultType`, so the inventory server is not at fault. For backward compatibility, a client that receives a result from a server on an earlier version MUST treat the absent field as `"complete"`. Oluwaseun fixes his client to apply that default, so it parses the older replies as though they contained `"resultType": "complete"`.